**Short, practical AI lessons for life scientists with no AI background**

A bench researcher, a computational scientist or a clinical scientist in the life sciences who has never used AI can start without any preparation. The lessons suited to this person are brief, between 2 and 7 minutes each, and the majority consist of doing an exercise directly in Claude. They make up the Claude Academy course AI Fluency for Scientists, which is in beta.